The comps-analysis skill (market-researcher plugin, anthropics/financial-services) says to start from a simple comparable company template and add complexity only when needed. It gives four cases. Quarterly and LTM (last twelve months) figures are both included if seasonality matters. Free cash flow (FCF) metrics are added if cash generation is the key story. Industry-specific metrics, such as Rule of 40 for SaaS companies, can be included. More statistics rows are added when the analysis covers more than 5 companies.